# Phrasebook: the same Bedrock message request spelled in six SDK languages

A request to Claude Opus 4.6 on Amazon Bedrock's `bedrock-runtime` endpoint names a model, a token limit and messages. Each Anthropic SDK spells these differently. All entries use `us.anthropic.claude-opus-4-6-v1`, the US regional (CRIS) ID, which must be sent to a region such as `us-west-2`.

| Language | Method | Token limit | User message |
|---|---|---|---|
| Python | `client.messages.create` | `max_tokens=256` | `messages=[{"role": "user", "content": "Hello, world"}]` |
| TypeScript | `client.messages.create` | `max_tokens: 256` | `messages: [{ role: "user", content: "Hello, world" }]` |
| PHP | `$client->messages->create` | `maxTokens: 256` | `messages: [['role' => 'user', 'content' => 'Hello, world']]` |
| C# | `client.Messages.Create` | `MaxTokens = 256` | `Messages = [new() { Role = Role.User, Content = "Hello, world" }]` |
| Go | `client.Messages.New` | `MaxTokens: 256` | `anthropic.NewUserMessage(anthropic.NewTextBlock("Hello, world"))` in a `[]anthropic.MessageParam` |
| Java | `client.messages().create` | `.maxTokens(256)` | `.addUserMessage("Hello, world")` |

Go wraps its fields in `anthropic.MessageNewParams` and passes a context first. Java ends its `MessageCreateParams.builder()` chain with `.build()`. C# awaits the call.

**Getting a client.**

- Python imports `AnthropicBedrock` from `anthropic`.
- TypeScript uses the default export of `@anthropic-ai/bedrock-sdk`.
- PHP calls `Bedrock\Client::fromEnvironment()` after `use Anthropic\Bedrock;`, and a `global.` prefix on `model` switches to global routing.
- C# imports `Anthropic.Bedrock` and `Anthropic.Models.Messages`, then writes `AnthropicBedrockClient client = new(await AnthropicBedrockCredentialsHelper.FromEnv() ?? throw new InvalidOperationException("AWS credentials not configured."))`.

**A false friend.** TypeScript mixes styles: `awsRegion` on the client, but `max_tokens` in the request. Python and Ruby clients write `aws_region`, and Rust's `bedrock::ClientBuilder` uses `.region("us-west-2")`.

```typescript
import AnthropicBedrock from "@anthropic-ai/bedrock-sdk";

const client = new AnthropicBedrock({ awsRegion: "us-west-2" });

const message = await client.messages.create({
  model: "us.anthropic.claude-opus-4-6-v1",
  max_tokens: 256,
  messages: [{ role: "user", content: "Hello, world" }]
});
```

Pin an SDK version from before API version `2026-10-21`, since models numbered 4.6 or lower can return a 400 error for it on Bedrock.